Members of a Claude Team or Enterprise organization can't connect their Microsoft 365 work accounts until two people have approved, in order. One approval happens in Claude: an Owner goes to Organization settings > Connectors > Browse connectors and adds "Microsoft 365". The other comes afterward from the Microsoft side, where an Entra Global Administrator completes their own authentication and consents for the entire organization. This sequence is the organization-level gating of the Microsoft 365 connector.